The "Meet Claude Duet" webinar, which Anthropic scheduled for Dec 17, 2026 to present its proactive agent app Claude Duet, was aimed at a broad audience. Anthropic described it as being for "anyone with a lot on their plate who wants to make room for their best work." The company added that attendees needed no technical background.